**How do I map session threads to the workflow run that created them?**

*I see thread status events on my Managed Agents session stream, but I need to group them per run.*

Build the mapping from `session.thread_created`. In Claude Managed Agents (beta), a workflow run executes an agent-written program, and each agent in it works in its own session thread. A run's threads are the ones whose `session.thread_created` event carried that run's `workflow_run_id`.

Status events from those threads arrive on the session's event stream, alongside the run events. Each names its thread in `session_thread_id` (Java: `sessionThreadId`; PHP: `sessionThreadID`; C# and Go: `SessionThreadID`). Record which run each thread belongs to when it's created, then look up later status events by their thread ID.